**Worked example: saving a project note as a memory on Amazon Bedrock**

A developer wants to store one line of project notes in a memory store using the Claude API on Amazon Bedrock. The tool for this is the beta Create a Memory endpoint, `POST /anthropic/v1/memory_stores/{memory_store_id}/memories`, which creates a new memory in the named store.

**Address.** With the region and store ID held in variables, the request goes to:

```
https://bedrock.$AWS_REGION.amazonaws.com/anthropic/v1/memory_stores/$MEMORY_STORE_ID/memories
```

**Headers.** The endpoint accepts two optional Anthropic headers: `anthropic-version`, a string, and `anthropic-beta`, an array of `AnthropicBeta` values. The developer sends these values:

```
anthropic-version: 2026-10-21
anthropic-beta: managed-agents-2026-04-01
```

**Body.** Two parameters describe the memory. `content`, typed as string or null, is its UTF-8 text, and the string `path` gives its location in the store.

```json
{
  "content": "Release checklist is reviewed every Monday.",
  "path": "/projects/foo/notes.md"
}
```

**Size check.** The limit on `content` is 100 kB, or exactly 102,400 bytes, and this sentence is far below it. A 150,000-byte document would exceed the maximum for a single memory. At the other extreme, sending `""` would create an empty memory at the path.

**Result.** A 200 response holds a `BetaManagedAgentsMemory` object, a text document at a path inside a memory store. The example response lists `id`, `memory_store_id` and `memory_version_id`; the `path`; the timestamps `created_at` and `updated_at`; `content_sha256` and `content_size_bytes`; `type` with the value `"memory"`; and `content`. Since the developer left out the `view` query parameter, which defaults to `basic` on create, `content` is `null` in this response.